The Commerce agent decision record is a part of a project's `CLAUDE.md` that the commerce-builder plugin's `/scaffold-commerce-agent` command (`anthropics/commerce-agents`) has Claude write once the user approves the plan. It sits under this heading:

```
## Commerce agent decision record
```

When both a shopping and a merchant agent are built, each gets a subsection. The record includes `domain_search_notes` and `domain_rules`, plus the auth mechanism and where the principal (the user or merchant identity) comes from, but never a credential. Because `/add-commerce-flow` and `/author-commerce-evals` read it, it is updated when a decision changes.